Reconciling a month of freelance invoices takes far too long in a bookkeeping assistant built on the Claude API. It looks up each invoice, then the matching bank payment, then the client record, and the token count climbs with every step.

The cause is how standard tool use works. Each tool call is a round trip: Claude calls the tool, the result enters Claude's context, Claude reasons over it, and only then does it call the next tool. A chain of thirty lookups means thirty such trips, so both latency and tokens accumulate. Most of that intermediate data, such as the full payment records, is never needed again once the match is found, yet it still sits in context.

For chains like this, programmatic tool calling fits better. Claude composes the calls into a script that runs in the code execution container, and only the final output returns to Claude.